The network requirements request is a preparation task for Claude Tag, which is Claude working in a team's Slack channels on Team and Enterprise plans. It applies when any of the organization's services restrict traffic by IP address. The admin files the request with the organization's own network team and should do so early, because in many organizations a change to an IP allowlist takes days to approve.